Midway through the month, a physiotherapy clinic's administrator gave two new receptionists access to Claude and moved one manager to a higher tier. That same day a charge appeared on the company card, and she wondered whether it was an error, since the regular bill was still two weeks away.

The charge is expected behavior on a Claude Team plan. Adding members or upgrading seats, for example from Standard to Premium, triggers an immediate charge for the prorated amount. Prorated means that the cost covers only the remaining part of the billing period. The amount is not held back until the next cycle. An administrator who plans such a change should expect the payment method to be charged at the time of the change. Removal works differently: taking a member off the plan brings no immediate credit or refund.